An engineering director, Noor, is about to tell her teams that nobody can ship to production through Claude Code without an approved change ticket. The platform team has built a release gate, and she asks whether the statement is strictly true.

It needs a caveat. The gate is a Claude Code hook, a script that runs before Claude acts and can allow, ask, or block. That script runs with the environment of the session that starts it. An engineer who changes that environment can still change the gate's answer, even to allow a production release.

Placing the hook in managed settings means an engineer's own settings can't switch it off, but this limit still applies there. Calling `jq` by its absolute path, `/usr/bin/jq`, ensures a `jq` earlier on PATH is never used, though it does not remove the limit.